**Q: How do I get the claude-tag-wif-gateway-sample running on my laptop?**

Install `requirements-dev.txt` into a Python virtual environment, copy the example config, edit `config.yaml` with your real values, and start the Claude Tag sample gateway with uvicorn:

```bash
python3 -m venv .venv && .venv/bin/pip install -r requirements-dev.txt
cp config.example.yaml config.yaml
.venv/bin/python -m uvicorn gateway.main:create_app --factory --port 8000
```

Docker is the other route. Build the image, mount `config.yaml` read-only at `/app/config.yaml`, and pass downstream credentials as environment variables with `-e`:

```bash
docker build -t claude-tag-gateway-sample .
docker run -p 8000:8000 \
  -v "$PWD/config.yaml:/app/config.yaml:ro" \
  -e EXAMPLE_API_TOKEN=... \
  claude-tag-gateway-sample
```

The repository is unmaintained sample code, so review it against your own security requirements before any production use.